The subagent templates reference of the claude-automation-recommender skill, in Anthropic's claude-code-setup plugin, lists eight subagents (specialized Claude instances that run in parallel) in three groups:

- **Code Review Agents:** code-reviewer, security-reviewer, test-writer
- **Specialized Agents:** api-documenter, performance-analyzer, ui-reviewer
- **Utility Agents:** dependency-updater, migration-helper

A note in the file cautions that these are common patterns, and that custom subagents should be designed around the specific review and analysis needs of the codebase.